**Decision guide: an entry in `permissions.additionalDirectories` had no effect in Claude Code**

You listed a directory under `permissions.additionalDirectories`, and the Claude Code session doesn't have it as a working directory. Two causes are worth checking: an untrusted workspace and a network path.

**Is there a warning containing "this workspace has not been trusted"?**

If so, Claude Code found the entry in the project's `.claude/settings.json` or `.claude/settings.local.json` and held it back. The same happens to `permissions.allow` rules in those files, because allow rules from project settings require workspace trust. Your `deny` and `ask` rules aren't touched by this.

- For an interactive session, run `claude` in the project directory and accept the trust dialog.
- For a `-p` run, which is non-interactive and never shows the dialog, edit `~/.claude.json`. The warning prints the entry to set, in this form:

```text
projects["/Users/you/project"].hasTrustDialogAccepted: true
```

Copy the `projects` key exactly as your own warning shows it.

**Does the entry point at a network location?**

Claude Code refuses network paths as working directories and launches without them. An interactive session shows no message at startup, so look in the debug log for the text "is a network path, which cannot be added as a working directory". Running `/add-dir` with the same path displays that message directly.

- Remove the network path from the settings file that lists it.
- On macOS or Linux, mount the share at a local path and add that local path in its place.
- On Windows, map the share to a drive letter and pass the drive at launch with `--add-dir`.